**Briefing: Endpoints and Trigger Types for Deployment Runs (Claude API Beta)**

The Deployment Runs page of the Claude API beta reference covers two endpoints along with Managed Agents types that describe what triggered a run.

**Endpoints.** The two operations differ in how much they cover:

| Operation | Method | Path |
|---|---|---|
| List Deployment Runs | `GET` | `/v1/deployment_runs` |
| Get Deployment Run | `GET` | `/v1/deployment_runs/{deployment_run_id}` |

List Deployment Runs is the call for listing runs, and its path ends at `deployment_runs`. Get Deployment Run retrieves a single run, which the caller identifies through the `{deployment_run_id}` segment at the end of the path.

**Trigger types.** Two types address the question of what triggered a run, at different levels of detail:

| Type | What it conveys | Alternatives |
|---|---|---|
| `BetaManagedAgentsTriggerType` | What triggered a deployment run | `"schedule"` or `"manual"` |
| `BetaManagedAgentsTriggerContext` | What triggered a deployment run, with trigger-specific metadata | `BetaManagedAgentsScheduleTriggerContext` or `BetaManagedAgentsManualTriggerContext` |

`BetaManagedAgentsTriggerType` is the simpler of the pair, because it is limited to the strings `"schedule"` and `"manual"`. `BetaManagedAgentsTriggerContext` is a union type, so any value of it is either a `BetaManagedAgentsScheduleTriggerContext` or a `BetaManagedAgentsManualTriggerContext`. Of the two, the context type is the one whose description includes metadata specific to the trigger, while the trigger type is described only as what triggered the run.